The Code of Conduct of the Model Context Protocol (MCP) project governs every project channel, repository and meeting. Reports under it are sent by email to mcp-coc@anthropic.com. The project's Community Moderators handle those reports under the Contributor Ladder, and they escalate a case to the Core Maintainers when that is needed.